**Briefing: the Qt Development Skills plugin**

Qt Development Skills is a plugin listed in the Claude marketplace at claude.com/marketplace/plugins/qt-development-skills. Its listing describes the contents as "agentic engineering skills for Qt software development," so the plugin is aimed at people who build software with Qt and work with C++ and QML code.

Three kinds of work are named in the description. The first is Qt C++/QML code review, in which existing code is examined. The second is QML coding, which means writing code in QML. The third is Qt C++/QML code documentation, in which code is documented. Review and documentation are each described as covering both Qt C++ and QML, while the coding skill is described for QML.

A caution comes attached to the description, and it reads in full: "These skills use AI and can make mistakes. Always double-check the output carefully." The warning is written about the skills as a group and makes no exception for any one of them. A code review, a piece of QML and a passage of documentation produced with Qt Development Skills are therefore all output that the user is told to verify.

The marketplace entry also offers a "View source" link for the plugin's source, and it showed an install count of 2,629.